**`maxTunnels` and `handshakeTimeoutMs` in srt**

`maxTunnels` and `handshakeTimeoutMs` are two limits on TLS termination (`tlsTerminate`) in Anthropic Sandbox Runtime (srt). `maxTunnels`, 256 by default, caps how many tunnels are terminated at once. Past the cap, a CONNECT request is answered `503` with the header `X-Proxy-Error: too-many-tunnels`, whether or not it would have carried TLS. `handshakeTimeoutMs`, 10 s by default, is counted from the CONNECT, and a tunnel that has not finished its TLS handshake in that time is closed.